Native Meeting SDK Multi-Platform Delivery and Native Video SDK Multi-Platform Delivery are use cases in `zoom-general`, the cross-product reference skill of the partner-built Zoom plugin in Anthropic's knowledge-work-plugins repository. Both align implementations on several platforms under one auth/version strategy. The Meeting SDK case covers Android, iOS, macOS and Unreal and needs `zoom-meeting-sdk` plus platform skills. The Video SDK case covers Android, iOS, macOS and Unity and needs `zoom-video-sdk` plus platform skills.